**Q: My understanding is that the Infor M3 connection check in Claude for Manufacturing doesn't touch orders or inventory at all. Is that right?**

Yes, that is correct. The plugin tests the M3 connection with one call, `MNS150MI_GetUserData_CurrentUser`, exposed as the tool `M3_MNS150MI_GetUserData_CurrentUser`. The plugin's shared ERP file, `shared/erp-connectors.md`, says this call pulls no business data.

What comes back is four values for the signed-in user:

- `Company`
- `Division`
- `Facility`
- `Warehouse`

The test matters because Claude for Manufacturing treats an ERP connector as live only when its tools exist in the session and return.